**Exceptions to the Bash sandbox's hidden credentials in Claude Code**

The default hidden-credentials list in Claude Code's Bash sandbox (macOS, Linux, and WSL2, v2.1.341 or later) keeps locations such as `~/.aws` from sandboxed shell commands. Each of these situations can let the commands read a hidden location anyway:

* You start Claude Code inside the location.
* You grant write access to it, such as with `--add-dir` or with `filesystem.allowWrite` in your user settings.
* On Linux and WSL2, the location is created or replaced after a command starts.